Seeing `budget_reached` as the stop reason on a Claude Managed Agents (beta) session indicates three things. The session's list cost, meaning its consumption priced at public list rates, arrived at the cap set in `max_list_cost`. The session then paused. It is now idle and has stopped issuing new model requests. The cap comes from the `budget` object that was passed when the session was created.